# Worked example: a long refactoring conversation in Claude Code

Priya is several hours into a refactor in the terminal, using `opusplan` and working outside fullscreen. Before relying on newer features, she checks what she has installed:

```
claude --version
```

The output shows 2.1.361. The Claude Code changelog, which records new features, improvements and bug fixes by version, dates that release to January 6, 2027, and lists three additions that she ends up using.

**A notice about the planning model.** Her conversation has grown past 200K tokens, and Claude Code tells her that `opusplan` is planning with Sonnet. Version 2.1.361 added this notice. Planning with Sonnet happens in two situations: conversations past 200K tokens, and places where Opus isn't allowed.

**Reading from before a compaction.** The conversation was compacted earlier, and she wants to reread a decision made before that point. She opens the transcript with ctrl+o and presses `o`. The release added this key as the way to read messages from before a compaction when outside fullscreen.

**Reversing a rewind.** She uses `/rewind` to step back, then sees that she went too far and lost work she wanted. She opens the `/rewind` menu again and picks the undo that 2.1.361 added, which brings back both the messages and the files she rewound. Timing matters here, because the undo is for use right after a rewind.